**Entry bundles and the leaf version byte**

An entry bundle is a run of consecutive leaf entries from the Access Transparency transparency log (beta), read from the Claude Compliance API at `GET /v1/compliance/transparency_log/tile/entries/{index}`. A leaf's own bytes in a bundle are the only place that shows its schema version. The Activity Feed does not report the version, and the proof endpoints do not either. A verifier can work without it: the rebuild rule picks which versions to try for an event from the optional fields that the served event has as strings.